**How to clean sales history before computing velocity**

These steps follow the inventory-planner skill in Anthropic's small-business plugin (repository anthropics/knowledge-work-plugins). The skill has Claude compute velocity, or units sold per day, over a 7-day and a 28-day window, and it lists distortions to strip out of those numbers.

1. **Drop the empty-shelf days.** Divide units sold by the days on which the item was actually available. A day with zero stock is not a day of zero demand, and leaving such days in the denominator permanently under-orders the very items that keep running out.
2. **Isolate unusually large orders.** A bulk or wholesale order well outside the normal order size skews whichever window it falls in. Identify it, report it, and offer the numbers both with it and without it.
3. **Date returns by the sale.** Net a return out of the period in which the item was sold, not the period in which it came back.
4. **Mark promotions.** A stretch with a discount running is not a baseline. Where promotion data is available, mark those periods. Where it is not and the owner mentions a sale, ask the owner.
5. **Set new items aside.** With under 28 days of history an item has no reliable 28-day velocity. Report "not enough history" by SKU instead of annualizing one week.

A gap of more than 50% between the 7-day and 28-day rates is a signal to open the underlying orders before recommending anything. One wholesale order of 40 units can lift a slow seller to apparent bestseller status for a single week, and ordering on that spike "is how a pallet gets bought."